Kwame is adding a feature to the Model Context Protocol (MCP) server that exposes his team's Rust project. When someone saves a source file, connected clients should learn that their copy is out of date. He had sketched a custom message with the file path in it, which no other client would understand.

MCP 2026-07-28 already defines the message, `notifications/resources/updated`. It tells the client that a resource has changed and may need to be read again. A complete example:

```json
{
  "jsonrpc": "2.0",
  "method": "notifications/resources/updated",
  "params": {
    "_meta": {
      "io.modelcontextprotocol/subscriptionId": "listen-1"
    },
    "uri": "file:///project/src/main.rs"
  }
}
```

`uri` names the updated resource, and the `_meta` key names the subscription. Kwame's server sends this only for resources that a client opted in to through the `resourceSubscriptions` field of a `subscriptions/listen` request, and only after acknowledging that subscription.